**Q: Go, Java, C#, Rust: what are the setter names for pointing the ordinary Anthropic client at Claude in Amazon Bedrock with a bearer token?**

Each SDK needs two settings: the base URL `https://bedrock-mantle.{region}.api.aws/anthropic`, and your bearer token passed as the API key.

| SDK | Standard client | Base URL | Bearer token |
| --- | --- | --- | --- |
| Go | `anthropic.NewClient()` | `option.WithBaseURL()` | `option.WithAPIKey()` |
| Java | `AnthropicOkHttpClient.builder()` | `.baseUrl()` | `.apiKey()` |
| C# | `AnthropicClient` | `BaseUrl` | `ApiKey` |
| Rust | `Client::builder()` | `.base_url()` | `.api_key()` |

Replace `{region}` with your AWS region, such as `us-east-1`. Configured this way, the standard client reaches the `bedrock-mantle` endpoint with bearer-token authentication only. SigV4 signing requires each SDK's dedicated Bedrock Mantle component.